**Q: Can I switch a Cowork plugin off without deleting it? And what if I only want to cut off one of the services it talks to?**

You can do both. Open the installed plugin from **Customize > Plugins** in Cowork, and you'll see what it contains: its skills, connectors, agents, and hooks.

To turn off the entire plugin, select **Disable plugin**. For a single service, go to the plugin's **Connectors** tab. Connectors are MCP servers that give Claude access to external services, and each one is connected or disconnected on its own there. If a plugin includes two connectors, for example, you can disconnect one and leave the other connected.